**Case study: a `401` after a bare-metal job changed how it fetches its Idira SWA token**

A nightly reporting job on a bare-metal host reached the Claude API through Workload Identity Federation. Idira Secure Workload Access (SWA) issued a JWT-SVID, a short-lived token carrying a SPIFFE ID, and spiffe-helper stored it in a file for the Anthropic SDK. The team then switched to a token provider, a function in the job that fetches the JWT-SVID straight from the SWA Agent. The next run returned `401` `authentication_error`.

**Diagnosis.** The **Authentication events** tab of the Workload identity page in the Claude Console (`platform.claude.com/keys/workload-identity?tab=history`) gave the reason `match_subject_prefix`. In the file setup, SWA identifies spiffe-helper itself, so the federation rule held the helper's SPIFFE ID. With a provider, the rule has to match the ID of the workload, and on this host the two were different.

**Rejected fix 1: a wildcard.** One engineer suggested ending `subject_prefix` with `*` to cover everything in the node group. A wildcard is meant only for IDs in which some part changes. This job's ID was stable, so the rule should name all of it.

**Rejected fix 2: stretching the rule over a neighbor.** A second job on the host needed different access, and someone proposed handling both at once. The pattern is one rule per Anthropic service account, so that job received a new rule and a new service account.

**Accepted fix.** After confirming that the token's `sub` claim was the job's own SPIFFE ID, the team placed that full value, which follows the default Unix template `spiffe://<trust-domain>/<node-group>/workload/<identifier>`, in `subject_prefix`.

**Verification.** On the rerun, Claude replied and the Authentication events tab listed a successful exchange. Those two results together show a working SWA federation setup.